**Q: My Messages API request with async tools fails with `` `tool_result` blocks must come before other content ``. What triggers this?**

Other content, such as text or an image, comes before a late result in your `messages`. A late result is a `tool_result` block that you send for an async call after its first, running result (`status: "running"`), for example a progress update or the final output.

This message triggers the error because the text block sits ahead of the late result:

```json
{
  "role": "user",
  "content": [
    {"type": "text", "text": "The build just finished."},
    {"type": "tool_result", "tool_use_id": "call_id_here", "status": "completed", "content": "Build passed."}
  ]
}
```

Here `call_id_here` stands for the `id` of the call's `tool_use` block. Check the message before this one as well: the API merges consecutive `user` messages, so text or an image there also counts as coming first.